At a consulting company, staff use Claude Enterprise, and the security team already pulls its audit records by program. Now the engineers have a separate Claude API organization, and the security lead, Farah, would rather not watch two streams of events.

She doesn't have to. Organizations that already use the Compliance API for Claude Enterprise can add their Claude API organization to the same parent organization. With both under that parent, they can filter activity across the two from a single feed.

Anthropic described this option on March 30, 2026, when it announced the Compliance API for the Claude Platform, which gives admins programmatic access to audit logs. The condition is existing use of the Compliance API for Claude Enterprise, which Farah's company meets. Her step is to add the engineers' Claude API organization to that parent organization.